**Choosing a remedy by the cause of slow Claude API tasks**

Read the records of the slowest tasks first, then find the matching cause below.

**The loop keeps calling tools and never concludes.** Have the application enforce a cap on calls per task. The cap is crude and on its own ends the task without an answer, so pair it with a last-call message: one turn ahead of the cap, tell the model that its next call is the final one.

**An unattended agent spends far more tokens than the job needs.** Give it a task budget, one token allowance for the whole loop that the model sees counting down. Size it above what healthy tasks use, because an allowance that is too small can make the model quit early or shrink the task.

**The slow tasks include 429 errors.** The waiting comes from retries after rate limiting. Keep headroom under the rate limits so that these retries do not form the tail.

**Similar tasks are sometimes quick and sometimes slow, or a call stalls.** This is where a hedged request is expected to help: a second attempt begins at a deadline and the earlier finisher wins. Count how many tasks would reach the deadline, because each of them pays for another attempt, at a lower cost if the slower one is cancelled. Restrict hedging to operations that can safely run twice.

**The slow tasks are slow because they are long.** Do not expect much from a hedge here. The second attempt has the same long job to do, and the extra charge still applies.

Whichever remedy is chosen, check answer quality on the eval afterward.